`/debug-zoom`, a skill in the partner-built Zoom plugin for Claude, specifies an output made of five parts for a broken Zoom integration. They are listed in this order: the most likely failure layer, ranked hypotheses, targeted fix steps, a verification checklist, and relevant skill links. A failure layer here means the part of the integration that is failing, such as auth, webhook or MCP transport.